**`LeaveSession` and `Cleanup` on app close**

`LeaveSession` comes before `Cleanup` when a Zoom Video SDK Windows app closes, according to the production checklist in the Zoom plugin's guide. The plugin's review also checked how the samples released resources, and it found that all of them correctly implemented cleanup in their form or window closing handlers.

```
[ ] Cleanup: LeaveSession before Cleanup on app close
```